How long can a backend take when a script written by Claude asks it for something? A developer of a newsroom archive tool hits this question because `rebuild_index` sometimes runs far longer than usual, and answering with `status: "running"` produced the Messages API 400 error ``a `tool_result` for a call made by a program``.

In programmatic tool calling, where Claude's own code makes the call, the code waits about 4 minutes for the result, and that result has to be a single final one.

- If the rebuild ends inside that window, send one final result when it's done.
- If it runs longer, still send one final result inside the window, and state in it that the work continues.

In the second case Claude can collect the output through a later tool call. The developer could add a custom `index_status` tool that reports how the rebuild is going.